**`repository_renamed` versus `repository_not_available`**

`repository_renamed` and `repository_not_available` both answer a former GitHub name in a Claude Tag Bundle repository update, but for different changes. A renamed repository returns `400` with `repository_renamed`, and a repository transferred to another connected GitHub organization can return it too. A renamed GitHub organization's former `owner/*` entry returns `repository_not_available`. With `repository_renamed`, `error.details.current_names` maps each former name to its current one; correct the list and resend it. The Claude Tag API is in beta for Claude Enterprise organizations only.